**Does leaving the terminal view end the agent's work?**

No. A Claude Managed Agents session continues after you disconnect from it, and its complete history is loaded the next time you connect, so you can read what happened while you were away. This is called detaching. In the terminal view of `ant beta:sessions connect`, available with `ant` CLI 1.32.0 or later, you detach by pressing Ctrl+C. Ctrl+D does the same, but only when nothing is typed on the input line.